**I enabled `mid-conversation-tool-changes-2026-07-01` on the Claude API and want to pass a tool by value partway through a chat. Is that beta enough?**

Not for that. `mid-conversation-tool-changes-2026-07-01` covers changing Claude's tools by reference. Changes by value require a different beta, `inline-tools-2026-09-15`, and since that one handles changes by reference as well, it serves both styles.

Check the platform before switching. `inline-tools-2026-09-15` is listed for the Claude API, Claude Platform on AWS, Claude Models on Google Cloud (Anthropic managed) and Microsoft Foundry. Amazon Bedrock and Google's Vertex AI are not on that list. The model must also be one that supports mid-conversation system messages, such as Claude Opus 5.5 or Claude Sonnet 5.6; Claude Sonnet 5 does not qualify.